**Q: When Claude audits a notebook with the cookbook-audit skill from claude-cookbooks, I assume it can jump straight to the notebook and check the style guide only if something looks off. Is that right?**

No. The cookbook-audit skill in the anthropics/claude-cookbooks repository marks this as important: always read `style_guide.md` first, before conducting an audit. The reason given is that the style guide contains the canonical templates and the good and bad examples that the audit refers to.

The guide has templates and examples for four areas:

- problem-focused introductions with Terminal Learning Objectives (TLOs) and Enabling Learning Objectives (ELOs)
- prerequisites and setup patterns
- core content structure
- conclusions that map back to the learning objectives

Reading it is also step one of the skill's workflow.